Claude Platform on AWS uses Claude API model IDs and not Bedrock-style IDs. Claude Opus 5.6, for example, is `claude-opus-5-6` there, whereas its Amazon Bedrock ID is `global.anthropic.claude-opus-5-6`. Where the Claude API has an alias for a model, Claude Platform on AWS uses the dateless form. It follows Anthropic's first-party model lifecycle.